`did not accept` is the text that a session's deployment log must contain after two of the Keycloak realm tests for a self-hosted Claude Managed Agents deployment's workload authorization grants. In the first, the administrator takes a single role off the test agent's user and has the agent call a tool that needs that role, repeating this for each role. In the second, the administrator changes the MCP server's URL in every scope's mapper before the agent calls a tool.